**Three settings on a Linked billing OAuth app**

An app set up for Linked billing is an OAuth app with three things configured: client authentication, an operator service account (the developer's identity for sending billed requests), and a default workspace. All three are needed, and they come before building the flow that links a customer's Claude organization and bills Claude API requests to it. Linked billing is in beta.